A contractor named Devon is writing a typed wrapper around the calls that his client's logistics tool makes to Claude Managed Agents. He has reached the call that puts a finished session away, and he has stubbed its return value as a plain boolean because he expected only a yes or no.

That stub is the wrong shape. Archive Session, the beta endpoint at `POST /v1/sessions/{session_id}/archive`, returns a `BetaManagedAgentsSession` object. This object represents a Managed Agents session, and its `type` field holds the value `session`. An excerpt of the 200 example response shows it:

```json
{
  "id": "sesn_011CZkZAtmR3yMPDzynEDxu7",
  "title": "Order #1234 inquiry",
  "type": "session"
}
```

Devon should declare the wrapper's return type as a session object and parse the JSON body accordingly, which gives his code fields such as `id` and `title`.